The prompt cache on the Claude API can restart when a request differs from what came before. A change to the model, the tools or a request setting can cause this, and so can an edit to anything already sent in the conversation. To keep getting cache hits, hold the configuration steady and keep history append-only, adding new content at the end and leaving earlier content untouched.